**Q: I'm a little nervous about this. If I tell `/corporate-legal:customize` to change a setting, my understanding is that it checks with me before saving anything. Is that so?**

Yes, confirmation comes before the write. The customize skill in the corporate-legal plugin (Anthropic's anthropics/claude-for-legal repository) tells Claude to follow a set sequence. Claude asks what you want to adjust, shows the current value, asks for the new value, explains what changes downstream, gets your confirmation, and only then writes the change to the config. The opening question in the skill reads:

> What would you like to adjust? Pick a section, or describe the change in your own words.

The skill also directs Claude to handle one change at a time and not to re-ask the whole setup interview.